Sending an input to the right specialized prompt can be done in two LLM calls: one to classify and one to answer. A dictionary supplies both the choices (its keys) and the prompts (its values). Given a `selector_prompt` that lists `list(routes.keys())`, the flow is:

```python
route_response = llm_call(selector_prompt)
route_key = extract_xml(route_response, "selection").strip().lower()
selected_prompt = routes[route_key]
return llm_call(f"{selected_prompt}\nInput: {input}")
```

`llm_call` sends a prompt and `extract_xml` reads a tag from the reply. Anthropic's December 2024 Claude Cookbook notebook "Basic workflows" implements this classify-then-respond flow in its non-production Python sample `route`.